A brand manager at a cosmetics company plans to launch a new serum in three countries and has two candidate names. She assumes that she can check everything in a single pass and is working out how to schedule the review.

With Haloo Trademark Clearance in Claude, the unit of work is smaller than that. Each search covers one mark in one jurisdiction. Global clearance therefore runs as separate jurisdiction-by-jurisdiction searches. For her plan, two names across three jurisdictions means six searches, one for every pairing of name and jurisdiction. According to Haloo's listing in the Claude marketplace, each search generates its own ranked results with conflict scores and an editable clearance memorandum with jurisdiction-specific legal analysis. She should ask Claude to run a clearance search for one name in one jurisdiction, then repeat for the other combinations.